**Comparing answers with and without graph context**

To see what a knowledge graph adds, the Claude Cookbook's Python knowledge graph notebook puts one question to `claude-sonnet-5-5` twice. The first attempt carries only the question. The second includes the relevant portion of the graph as plain text, one edge per line with its source entity, predicate and target, so the model can reason over the relations. Turning a slice of the graph `G` into such triples is subgraph serialization, carried out by `serialize_subgraph`, whose final lines are shown here.

```python
sub = G.subgraph(nodes)
lines = [f"({s}) --[{d['predicate']}]--> ({t})" for s, t, d in sub.edges(data=True)]
return "\n".join(sorted(set(lines)))
```